**What happens after you let Anthropic use your Claude conversations**

Someone who agrees to have their chats or coding sessions used to make Claude better has that data handled under several layers of privacy protection. These include separating the data from the person's user ID and restricting who can access it. Anthropic describes these safeguards for its consumer products, which are Claude Free, Claude Pro and Claude Max, plus Claude Code sessions run through those accounts. Together they are the privacy protections that accompany a consumer user's permission to help improve Claude.